Before reorganizing teams, a recruiting firm wants a grid with connectors down the side and custom roles across the top. The developer has been filling cells by asking teammates what they can use in Claude Enterprise.

Three endpoints in the Admin API's Connectors API supply the grid. `GET /v1/organizations/connectors` lists the organization's connectors, including any Anthropic added, and `GET /v1/organizations/connectors/{connector_id}` returns one. Each shows whether it's on, which tools it restricts and who added it. For the cells, `GET /v1/organizations/connectors/{connector_id}/rbac_roles` returns what each custom role allows on that connector, so the developer calls it once per row with the connector's `id`.

A Compliance Access Key with `read:compliance_org_data` can make these reads while the Compliance API is on. The API is in beta for Claude Enterprise, requires `anthropic-beta: ce-connectors-2026-09-16` on each request, and is unavailable with HIPAA readiness enabled.